`egressProxyUrl` (a fixed HTTP proxy) and `egressProxyPacUrl` (a proxy auto-config file) affect how Claude Desktop on 3P treats other values. When either key is set in an MDM (mobile device management) profile that contains only app-behavior keys, the app ignores user or server values that could undo the key. An organization that relies on any of those values has to set them in MDM.